A user working in the Claude tab of Claude Desktop on 3P (19.39161.1 or later) may find that one of Claude's shell commands did not run and that Claude never asked for permission to run it. In a Manual mode session, that is the outcome for a command flagged by the inference provider's review of shell commands.